Signing secret rotation in Inference hooks (Claude Enterprise), done with **Rotate secret**, is an immediate cutover, yet it doesn't instantly end traffic signed with the old secret. For a brief time afterward, requests bearing the previous secret's signature can still reach the organization's AI security server, the endpoint that returns allow or deny verdicts. The server's signature verification has to handle this switchover.